**The quiet-agent reminder pattern**

The quiet-agent reminder is a beta pattern on the Claude API for agents that make long runs of tool calls. The application counts the tool-calling steps that show the user nothing. After several of these silent steps, it sends a turn-scoped system message, which is an instruction lasting until the next user message, asking Claude for an update. Because the reminder waits for a stretch of silence, it arrives only when a waiting person needs it.